**A user's daily activity with Chat and Cowork unified turned on**

Activity recorded while members had Chat and Cowork unified turned on has its own types in the beta organization Analytics API of the Claude API. Cowork session activity is covered by `BetaAnalyticsChatCoworkUnifiedSessionsMetrics`, and chat activity by `BetaAnalyticsChatCoworkUnifiedChatMetrics`. For a single user on a single day, Cowork session activity sits in `sessions` and chat activity in `chat`, both within the object `BetaAnalyticsChatCoworkUnifiedMetrics`.

```
BetaAnalyticsChatCoworkUnifiedMetrics object
```